Files in the Claude Files API stay in storage until they are deleted or until an optional expiry is reached. An application that has finished with a file and set no expiry therefore has to remove it explicitly. With Anthropic's TypeScript SDK (0.119.0 or newer, out of beta), removal means handing the file's ID to `client.files.delete`.

```typescript
const fileId = "file_011CNha8iCJcU1wXNR6q4V8w";
await client.files.delete(fileId);
```